**Q: `wag` shows up next to `mcp_oauth` and `static_bearer`. What is it?**

It stands for workload authorization grant, and it's one of the three MCP credential types that a vault can hold in Claude Managed Agents (beta, header `managed-agents-2026-04-01`). A vault is the store of third-party credentials that you reference by ID when creating a session.

Two things set `wag` apart. You store no token, whereas the other two types take an `access_token` or a `token` from you. The identity also differs: the agent calls an OAuth-protected MCP server as itself rather than as a user. Like the other MCP types, a `wag` credential is keyed by `mcp_server_url`.